**Eval job refused in CI over trust**

*My Claude Code plugin evals work on my laptop, but the CI job exits 1 because it can't ask me to trust the plugin directory. Fix?*

Add `--trust-plugin` to the command:

```bash
claude plugin eval . --trust-plugin
```

`claude plugin eval` has a first-run trust prompt. When Claude Code doesn't already trust the job's checkout directory, the job needs that prompt, and a run that can't ask is refused with exit 1. The flag, which is off by default, skips the prompt, so the job is never refused by it or left waiting at it.

Use `--trust-plugin` only for a plugin whose code and eval suite you would run yourself.